Most of what Claude does for Noor's data team finishes within two minutes, and she wants restarts to wait that long. She has two numbers to pick and doesn't know which comes first.

For a Claude Code self-hosted runner, the process that executes cloud sessions in a self-hosted environment (public beta on Team and Enterprise plans), she chooses `--drain-wait-sec` first. It should be about as long as the turns and background tasks she wants to let finish, and the wait ends early if they finish first. The stop timeout, the supervisor's wait after `SIGTERM` before killing the runner, is then at least that wait plus 80 seconds at default settings.

With `--drain-wait-sec 120`, the `90` in the standard recipes becomes `200`. On Kubernetes:

```yaml
terminationGracePeriodSeconds: 200
```

On Docker Compose:

```yaml
stop_grace_period: 200s
```

If she changes other shutdown settings, the 80 may no longer hold.